Ravi joined a startup, linked his GitHub account in the browser at claude.ai/code, and opened the repository picker. The company's private repository, the one he was hired to work on, isn't in the list.

With a browser connection, Claude Code cloud sessions list a private repository only when the Claude GitHub App has access to it. The app has to be installed on the account or organization that owns the repository, and it has to be given access to that specific repository. The installation page is:

```text
https://github.com/apps/claude/installations/new
```

Since the company's GitHub organization owns this repository, the installation belongs there. Ravi can install the app on the organization and grant it access, or ask an organization owner to install or approve it.